Azure Identity is the client library that can fetch the Microsoft Entra token for Claude API federation in workloads already using it, replacing direct calls to Azure's token endpoints. Request the token through `DefaultAzureCredential` with the scope `api://<APP_ID>/.default`, where `<APP_ID>` is the audience app registration's client ID. Then supply it to the Anthropic SDK's identity token option, such as `identity_token_provider` in Python. The library picks the right endpoint on every Azure platform, AKS with Entra Workload Identity included.